A concert promoter's prototype used Claude Mythos 5.1 on the Claude API to compare venue availability, reasoning after each lookup. Production will run on Claude Platform on AWS, and the developer needs to know what carries over.

The reasoning between lookups is interleaved thinking, part of adaptive thinking. Claude Platform on AWS lists no Mythos models for it, so the agent needs another model. In the Messages API and in Managed Agents alike, it is available on Claude Fable 5.2, 5.1 and 5; Claude Opus 5.6, 5.5, 5, 4.8, 4.7 and 4.6; Claude Sonnet 5.6, 5.5, 5 and 4.6; and Claude Haiku 5.5.

Claude Opus 4.5 and Claude Haiku 4.5 are a narrower case on this platform. They have interleaved thinking in beta on the Messages API, only with the deprecated extended thinking.